**Q: First-timer here. I paused halfway through adding a second host to our Claude Enterprise MCP tunnel so the forward proxy could be configured. It's ready now. Do I restart with the full Docker Compose setup?**

No. Because your new install began with the add-a-host steps, pick those up where you stopped. The same goes for an install that began with the add-a-cluster steps.

Any other new install follows the Helm setup or the Docker Compose setup, from the beginning or from wherever it was paused. That setup covers everything remaining, including revoking any setup token as soon as setup passes.

One exception comes first: if your setup actually failed, treat it as a failed setup and run setup again.